**Per-request token usage and refusal details in Managed Agents**

When the question is how many tokens one individual model request used, the beta Claude Managed Agents API answers with the object `BetaManagedAgentsSpanModelUsage`. A different need, getting information about a refusal in structured form, is met by a second object type from the session Events API. That refusal object is named `BetaManagedAgentsSessionRefusalStopDetails`.